`/code-review` in Claude Code gained folder-level REVIEW.md support in version 2.1.334. When a review runs locally, it also follows any REVIEW.md files found in the folders above a committed change. The changelog states the behavior for local reviews and for changes that have been committed. Claude Code is Anthropic's agentic coding tool, and `/code-review` is one of its slash commands.